**What Claude actually reads about an MCP tool**

To call an MCP tool correctly, Claude relies on a name, a description and an input schema that lists the inputs and their types. The body of the function is invisible to it. Part of the definition for a room search tool looks like this:

```json
{
  "name": "find_available_rooms",
  "description": "Find rooms that are available for one hour and seat enough people."
}
```

The MCP Python SDK builds that definition from the code: the name comes from the function name, the description from the docstring, and the input types from type hints such as `int` in `hour: int`. Those three pieces of the function need clear wording.